A usage credit spend limit on Claude Team and seat-based Enterprise plans is not an exact cutoff and can be slightly exceeded. The system checks whether a member is within the limit before allowing a request or message, but token consumption is calculated only once the request has been processed. A single request can therefore carry spending past the limit, and subsequent requests are blocked after that.